The fraud-review agent in the MongoDB Atlas cookbook for Claude Managed Agents writes two kinds of output to its database: its decisions and an append-only audit trail. Both go into the same Atlas cluster that the agent retrieves from. One cluster therefore serves as the agent's system of record, holding the records and verdicts, and as its audit backbone, holding the trail to which entries are only ever added.